**Overall skeleton for prompting an agent and watching it reply**

*First week with Claude Managed Agents and the Python SDK. I have a `session`. How do sending a prompt and reading live text fit together?*

Open the stream, send the prompt inside its `with` block, then dispatch on `event.type`:

```python
with client.beta.sessions.events.stream(
    session.id, event_deltas=["agent.message"]
) as stream:
    client.beta.sessions.events.send(
        session.id,
        events=[
            {
                "type": "user.message",
                "content": [{"type": "text", "text": "List the top-level folders."}],
            },
        ],
    )

    for event in stream:
        match event.type:
            case "event_delta":
                print(event.delta.content.text, end="")
            case "agent.message":
                print()
                for block in event.content:
                    if block.type == "text":
                        print(block.text, end="")
            case "session.status_idle":
                break
```

Order matters in Claude Managed Agents (beta): a connection opened after a model request started receives no deltas for that in-flight event, and missed deltas cannot be re-requested. The `event_delta` text is a best-effort preview, while the buffered `agent.message` is the authoritative record.